Rhizome AI, a plugin in the Claude Marketplace, gives Enterprise accounts a wider set of searchable data. Its listing says these accounts can also search 50+ more databases, all translated to English. The additional databases include those of Japan's PMDA, China's NMPA/CDE, South Korea's MFDS, Brazil's ANVISA and Taiwan's TFDA/CDE.